**If the Claude API strips reasoning from my agent's history, do the tool calls sitting next to it get thrown out too?**

They stay. Stripping touches only the thinking blocks, which hold Claude's reasoning. On a model that keeps only the turn in progress, such as Claude Haiku 4.5, a user message that isn't a tool result causes the Claude API to process the request as if the earlier thinking blocks were never there. Each `tool_use` block, each `tool_result`, and the assistant's text remain in place. An assistant message sent as `[thinking] [tool_use]` is processed as `[tool_use]`, and `[thinking] [text]` becomes `[text]`.

The stripped thinking uses no context window and isn't billed, but the prompt cache misses from the first removed block. This default also applies to Claude Sonnet 4.5, Claude Opus 4.1, Claude Opus 4, and Claude Sonnet 4 on platforms that still serve them.